Fourteen characters is the length to stay within when naming a metric for display in a Claude app's eval report. "Latency p95" fits, while "Latency p95 in seconds, excluding retries" would be cut off with an ellipsis in the full viewer's narrow legend. In the `/claude-api build-eval` layout the short form goes in the metric's `label` in `_state.json`, and the unit, qualifier and definition go in `metrics.md`.